The official Greenhouse MCP server, which connects Claude to a Greenhouse recruiting workspace, includes organization setup among its capabilities. Its Claude marketplace listing separates what Claude can manage from what it can look up. Claude can manage users, job permissions, departments, offices and custom fields. It can look up roles, sources, referrers, email templates, close and rejection reasons, and pay inputs.